The Claude Docs option "Anyone with the link", which shares a doc by link, is available on the Free, Pro, Max, and Ultra plans. It is also available on Team and Enterprise plans, with the condition that the plan is eligible. Anthropic listed this availability in the Claude changelog on Dec 14, 2026, in its entry about doc links opening without a Claude account.